# Self-test: MCP authorization pitfalls

Decide whether each statement about Model Context Protocol (MCP) authorization is true or false, then read the answer.

**1. A protected MCP server may accept an ID token from its own authorization server.**
False. It accepts access tokens only and never an ID token.

**2. Every MCP server should require the `typ` header `at+jwt`.**
False. The check applies when the authorization server follows RFC 9068, and then either `at+jwt` or `application/at+jwt` is valid. Because many authorization servers use a different value, the example servers in MCP's authorization guide leave `typ` unchecked.

**3. Server-Side Request Forgery is listed among the topics that matter most for client builders.**
True. Mix-Up Attacks and OAuth Authorization URL Validation are on that list as well. State Handle Hijacking matters most for servers whose tools return state handles.

**4. The credentials a server uses for token introspection can be reused in end-user flows.**
False. Client and server credentials are kept separate.

**5. Logging the full `Authorization` header is fine as long as clients get generic errors.**
False. Clients should get generic errors and the details should go in the server's logs, but `Authorization` headers, tokens, authorization codes, and secrets must be removed from those logs.

**6. An open `registration_endpoint` lets anyone register a client.**
True, on an authorization server that supports Dynamic Client Registration (DCR). Disable DCR if no client depends on it, or else restrict it with controls such as trusted hosts and rate limits.